**The request and display settings group**

"Request and display settings" is the label for three Claude API latency levers: caching, streaming and thinking display. Their goal is a shorter wait, or a shorter visible portion of it, with no change to what the model can do. Where neither the user's request nor the workload's profile sets an order, they are tested ahead of all other levers. Going first does not excuse them from the eval.